A school-club scheduling app relies on an older login library that can't verify ES256 signatures at all, so every Claude account login fails.

Sign in with Claude (a Beta Service) signs ID tokens with ES256 by default, and a library that can't verify ES256 is the case for switching the app to RS256. The person making the change needs the Admin role in the Claude Console organization. The steps are:

1. Open the app from the [OAuth apps](https://platform.claude.com/customers/oauth-apps) page.
2. On the **Settings** tab, set **ID token signing algorithm** to **RS256**.
3. Click **Save changes**.

The change takes effect within 2 minutes, and a token might use either algorithm until then. If the scheduling app later moves to a library that verifies ES256, setting **ID token signing algorithm** to **ES256** switches back.